Feedback on a design that suits a colleague is not automatically something AI can carry out. A gap separates the two, and a builder working with AI has to learn to convert one into the other. Lesson 7 of the Claude Academy course "AI Fluency for Builders", titled "Discernment for user experience", covers how to close that gap. It treats the two as separate artifacts and calls them a good critique and an actionable AI description.